**What does Delight.ai actually do, and how is it connected to Sendbird?**

Delight.ai builds AI agents for customer support, and those agents run on top of Sendbird's messaging, voice, and video infrastructure. That infrastructure handles 7 billion monthly conversations for enterprise companies. In Anthropic's Claude Code case study, Delight.ai is listed as a software startup located in North America, with AWS as the partner.

The product is described as an AI concierge, and Claude is its primary model. It resolves complex, high-stakes interactions that previously had to be escalated to a human. The industries it serves are retail, travel, B2B SaaS, and marketplaces.